**Q: Is Claude Fable 5.1 only on Anthropic's own API? Our team buys everything through a cloud provider.**

It is not limited to the Claude API. Claude Fable 5.1 (`claude-fable-5-1`), launched September 1, 2026, is available in five places:

- the Claude API
- Claude in Amazon Bedrock
- Claude Platform on AWS
- Claude Models on Google Cloud (Google managed)
- Claude in Microsoft Foundry

An AWS team therefore has two routes, Claude in Amazon Bedrock and Claude Platform on AWS, while Google Cloud and Microsoft Foundry each offer one.